A real-estate platform has an agent compare hundreds of lease documents. After an error the session sits idle and nothing restarts. The developer keeps waiting, unsure what to send.

In Claude Managed Agents (beta), an idle with stop reason `retries_exhausted` means the agent's turn failed, because retries ran out or the error can't be retried, such as a billing failure. The server sometimes starts a new turn itself, when a workflow run (a background execution of a program that runs many agents) ended and the agent hasn't read its result. If the session stays idle, the developer acts:

1. Read the `session.error` event that came before the idle.
2. Fix the cause that it reports.
3. Send a `user.message`, or read each run's `result` directly.

A run's `result` arrives on its `workflow_run.status_ended` event, for example `{"type": "completed"}`.